**Q: On my personal Max account I could use Remote Control and let Claude Code do computer use from the terminal. I switched to my company's Team account and neither one is there. Is my install broken?**

Your install may be fine, because the plans treat these features differently. Remote Control and computer use in the Claude Code CLI are available on Pro, Max, and Ultra. On Team and Enterprise plans both are Owner-enabled, so ask an Owner of your organization whether they have been turned on.

This applies when you sign in with a claude.ai account. One more thing can remove Remote Control regardless of plan: Claude Code turns it off whenever `ANTHROPIC_BASE_URL` points at a host other than `api.anthropic.com`, which is worth checking if your company routes requests through an LLM gateway.